**Q: I'm writing a small SDK helper to browse an agent's working folder remotely. What call should it wrap?**

There isn't one. In self-hosted Claude Managed Agents, an agent keeps its files in its sandbox's working directory, which is `/workspace` on Kubernetes and Docker Compose, and no API serves that directory.

How you move files depends on what runs your sandboxes:

- **Kubernetes or Docker Compose:** attach Git repositories, then have the agent upload files or run `git push`. The Files API can also attach files and download a session's outputs.
- **A worker that you start:** write to the working directory before sending the message and read from it afterward.
- **A container that you start per session:** mount a staged directory as the working directory and collect files after the container exits.